# Pairing session: a streaming reasoning demo on Claude Sonnet 4.6

*Two engineers adapt a Python demo to Anthropic's OpenAI SDK compatibility layer. Their `client` is an `OpenAI` client whose `base_url` is `https://api.anthropic.com/v1/`.*

**Priya:** I can't find a `thinking` argument on `create`.

**Tomás:** The OpenAI SDK doesn't have one. It goes in as an extra body field:

```python
response = client.chat.completions.create(
    model="claude-sonnet-4-6",
    messages=[{"role": "user", "content": "Who are you?"}],
    extra_body={"thinking": {"type": "enabled", "budget_tokens": 2000}},
)
```

**Priya:** Could I write `{"type": "adaptive"}` and skip picking a budget?

**Tomás:** That returns a 400 error on this layer. Adaptive thinking comes in another way: when a model rejects `enabled` in the native Claude API, the layer converts `enabled` to adaptive. You still have to include `budget_tokens` then, although it has no effect.

**Priya:** Will streaming survive the switch?

**Tomás:** Yes. `stream` and `stream_options` are fully supported, and so are `max_tokens`, `max_completion_tokens` and `parallel_tool_calls`. If you add an output limit, keep it above the 2,000-token budget.

**Priya:** The demo stops on `"\n"` or `"END"`.

**Tomás:** Keep `"END"`. Non-whitespace stop sequences all work, and a bare newline isn't one of them.

**Priya:** Then the side panel can show the reasoning as it arrives.

**Tomás:** Not from here. Responses from the compatibility layer exclude Claude's thinking. For that panel we would call the native Claude API, which can return summarized thinking.